Mei-Ling leads a small security team at a publishing house. She dreads adding yet another console to check now that editors use Claude on an Enterprise plan, and she has considered writing her own scripts to copy conversations into the tools her analysts watch.

The Compliance API fits this need. It carries Claude's activity feed events, chat data, and file content, and it can be integrated with tools an organization already runs: CASB (cloud access security broker), DLP (data loss prevention), eDiscovery, and SIEM (security information and event management) products. Many of those vendors have built integrations on the Compliance API. Mei-Ling's first step is to check whether her vendors appear in the list titled "Get started with Claude Compliance API integrations." The Primary Owner must enable the Compliance API before any of those tools can receive its data.